**What happens when a sandboxed command contacts a new host**

A shell command that Claude runs in Claude Code's Bash sandbox may try to reach a website or server, such as `example.com`, that has not been allowed. One of three things follows, depending on the permission mode: Claude Code asks you, the command connects, or it is blocked. Hosts that sandboxed commands can reach by default are the ones on the allowed list, which has no entries at first.